Organization, then workspace, then channel is the order in which settings are inherited for @Claude, the chat agent backed by remote Claude Code sessions. Anyone who needs this chain explained can find it in claude-tag-troubleshoot, a plugin in Anthropic's anthropics/claude-tag-plugins repository, which writes it as organization → workspace → channel. The plugin's `config-guide` skill includes an inheritance table.